**Reviewing a colleague's MCP gateway code for self-hosted Claude Managed Agents. After the signature and header, it checks `exp` and `aud`, then lets the call through. What's missing?**

Four checks are missing. An agent identity token, the short-lived JWT that the self-hosted server signs to name an agent, should be accepted only when all of these claims pass:

- `iss` equals your issuer URL.
- `aud` equals the receiver's own audience.
- `token_use` is `agent`.
- `exp` is in the future.
- `iat` is not in the future.
- An access rule allows `agent_id`.

Your colleague's code lacks `iss`, `token_use`, `iat` and the `agent_id` rule. The last one is what limits access per agent, because any agent's author can ask for a token for the gateway's audience. If a single check fails, the gateway should refuse the request.